**Stopping follow-up ideas you never use**

A graduate student, Tomasz, uses Claude in VS Code to clean up simulation scripts. He always writes his own follow-up questions and ignores the gray italic text that appears in the empty prompt box after each reply. He is also watching his plan's usage limits closely.

The gray text is a suggested next prompt from the Claude Code VS Code extension. Every suggestion uses a short background request that counts toward plan usage limits or API costs. The setting that controls suggestions is `claudeCode.promptSuggestions`, which defaults to `true`.

To switch them off, Tomasz searches VS Code's settings for `claudeCode.promptSuggestions` and unchecks the box. The change applies to new sessions and to sessions he reopens. The setting requires v2.1.326 or later, so on an older version he must update first.